**What's the connect token for?** Setting up an MCP tunnel on Claude Enterprise and I'd like to know what this thing guards.

It authenticates the outbound TLS connection that your tunnel client makes from your network. Because of that check, a client without a valid token can't receive your tunnel's requests. Someone who steals the connect token alone can divert requests to their own tunnel client, and those requests can fail. The thief can't read them, because a separate TLS session encrypts them from Anthropic to your proxy. That limit holds only while the connect token is all they have: paired with a setup token, or with the private key of your CA or server certificate, it lets an attacker impersonate your proxy and read requests.